On Claude Platform, the tool search tool handles two jobs: discovering tools and loading them, both on demand. "On demand" means that the discovery and the loading happen at the point when a tool is needed. The word "search" in its name refers to a search for tools, so it should not be confused with the web search tool, a separate Claude API tool that searches the web and cites the results.